**Q: Wasn't Cresta Conductor designed as a customer-facing product from the very beginning?**

A: No, it began as an internal tool. Cresta originally built an early version of Conductor, its agent builder, using Claude Sonnet and Claude Opus. The purpose was to help Cresta's internal teams support customer deployments. At that stage, the open question was whether Cresta could turn the system into a product that customers could use to build agents directly within the platform. Conductor's success in that internal work later gave the team confidence to bring the same capabilities to customers and partners.